# Code review: permission hooks for Claude Code 2.1.326 and later

A teammate submitted two Claude Code hooks, along with a note that the team runs some jobs in bypass permissions mode. The first hook ends with this unconditional line:

```bash
echo '{"decision": "block"}'
```

**Comment 1: the block is printed on every run.** Claude Code 2.1.326 (November 16, 2026) made a hook's `"decision": "block"` hold in more cases. A hook that always prints it may start blocking calls that used to go through. Print it only when the call should be stopped.

**Comment 2: the second hook rewrites a command while approving it and assumes the new command leaves the sandbox.** The same release changed this. When a permission hook or an SDK host rewrites a command during approval, the command stays in the sandbox if the original was checked as sandboxed. An approver that intends an unsandboxed run can add `dangerouslyDisableSandbox: true`.

**Comment 3: the description expects Claude to edit `.credentials.json`.** That file is one of Claude Code's sign-in files, and 2.1.326 changed Claude's file tools to refuse writes to them. The Bash permission check also began asking before more commands reach those files, so switching to a shell command may bring up a prompt.

**Comment 4: bypass permissions mode is treated as prompt-free.** Some tool calls in that mode were changed to ask for approval, or to be denied where no one can be asked. The PowerShell tool likewise began asking about some more commands even in bypass permissions mode, and refusing some of them. The jobs need to handle a denied call.